Message types 14 through 18 are the media data messages on the Zoom RTMS media WebSocket, as listed in the RTMS lifecycle guide of the partner-built Zoom plugin (anthropics/knowledge-work-plugins). Type 14 is audio, 15 is video, 16 is screen share, 17 is transcript and 18 is chat. The guide's handler parses each incoming message as JSON and switches on `msg.msg_type`, with one labeled case per type (bodies omitted here):

```javascript
case 14:  // Audio
case 15:  // Video
case 16:  // Screen share
case 17:  // Transcript
case 18:  // Chat
```